Before letting an automated agent run deployment scripts on her Windows workstation, a cloud engineer wants to know whether it could read her saved cloud sign-ins and private keys.

Under Anthropic Sandbox Runtime (srt), whose Windows support is alpha, the profile read grant makes parts of the user profile readable to sandboxed commands. Key and sign-in locations are protected paths: never granted, and explicitly denied to the sandbox group. In the profile they are `.ssh`, `.gnupg`, `.aws`, `.azure`, `.kube`, `.docker`, `.terraform.d`, `.wrangler`, `.vercel`, `.netlify`, `.claude`, `.config\gcloud`, `.config\gh` and `.config\configstore`.

The same tools' Windows locations are protected too. Under `%APPDATA%` these are `gcloud`, `GitHub CLI`, `gnupg`, `com.vercel.cli`, `netlify`, `xdg.config`, `terraform.d` and `terraform.rc`, and `%LOCALAPPDATA%\heroku` is covered as well. A session cannot grant read access to any of them.